**Q: Does GitHub Copilot actually use Claude, or is that only in one small feature?**

It is more than one feature. According to Anthropic's Code with Claude session page, GitHub's Copilot team ships Claude to millions of developers, and it does so in four places: chat, the CLI (command-line interface), the coding agent and code review. The same page says the Copilot team has become one of the most demanding users of the Claude Platform. That description is Anthropic's own, and it appears in the listing for a Code with Claude session about caching, harnesses and advisors when building on Claude at GitHub scale.